**Q: My team keeps talking about Claude Code and I'd like a proper introduction instead of picking it up from scattered tips. Does Anthropic have a beginner class?**

Yes. Look for Claude Code 101, the introductory course on Claude Code at Claude Academy, where it is listed as a place to start. The course teaches three things: what Claude Code is, how it works, and the core workflows for getting real work done with it. That means you get both the background on Anthropic's agentic coding tool for the terminal and the practical workflows for using it.